**Where custom-role connector permissions are enforced**

Connector permissions on Claude Enterprise custom roles are enforced on Anthropic's servers. They therefore apply across every Claude surface that routes connector traffic through Anthropic, for members whose role is set to "Custom." Claude on web and desktop gets full enforcement, and Claude Cowork (cloud and desktop) works the same way. Blocked connectors are hidden, blocked tools are grayed out, and the personal approval menu is limited to what the member's effective ceiling allows, meaning the stricter of the organization-wide tool policy and the highest role grant.